**Envoy Proxy, mitmproxy, Squid and LiteLLM**

These four existing tools can serve as the proxy in a Claude Code or Agent SDK deployment, and building your own proxy is also an option.

* Envoy Proxy is a production-grade proxy with a `credential_injector` filter for adding auth headers.
* mitmproxy is a TLS-terminating proxy for inspecting and modifying HTTPS traffic.
* Squid is a caching proxy with access control lists.
* LiteLLM is an LLM gateway with credential injection and rate limiting.